**An access request for EFS setup, as a conversation**

Priya is about to set up Enterprise Frontier Safeguards (EFS, in beta) on Claude Platform on AWS. Marco writes her team's IAM policies.

**Marco:** What does your sign-in principal need?

**Priya:** It needs permission to set up storage. `AnthropicFullAccess` includes that.

**Marco:** We write our own policies, so I'll copy from the "IAM actions for Claude Platform on AWS" page.

**Priya:** That page gives you part of it. For adding cloud resources and turning EFS on, it lists `AssumeConsole`, `CreateWorkspace`, `ListWorkspaces`, `GetWorkspace`, `UpdateWorkspace`, `RegisterKey`, `ListKeys` and `GetKey`. Ten more `aws-external-anthropic` actions must be allowed on `Resource: "*"` even if they're absent from it.

**Marco:** I have six with `ExternalStorage` in the name. Which are the other four?

**Priya:** `GetAccountPrograms` shows what Anthropic has approved for our organization. `GetAccountWorkspacePolicy` shows our policy for new workspaces, and `UpdateAccountWorkspacePolicy` changes it. `UpdateComplianceSettings` changes the Compliance API setting. That setting matters, because Anthropic refuses the EFS save when the Compliance API is off and Access Transparency therefore can't turn on.

**Marco:** Is anything needed from other AWS services?

**Priya:** Two AWS STS actions are required, `sts:GetWebIdentityToken` and `sts:TagGetWebIdentityToken`. Both come with `AnthropicFullAccess`, but our own policy has to grant the pair.

**Marco:** You also mentioned encrypting with our own KMS key.

**Priya:** A customer-managed key is optional. If we attach one to the workspace, my principal needs the KMS permissions for that key on top of everything above.